A support technician gets a call from Wei, who is working on a remote Linux box from Claude Desktop and wants to know whether shell commands in this particular session are isolated. The technician has no access to the telemetry dashboards.

The `/status` command answers the question for a single SSH session, in Claude Desktop 2.31226.0 or later. Wei opens the session, waits until Claude has finished replying, and enters this in the message box:

```
/status
```

A **Session info** card appears. If the organization's policy includes the sandbox, the card's **Sandbox** row shows a value, such as **On · Strict** when Claude Code reports the policy's sandbox turned on and running.

Should the row be missing, Wei sends a message, waits for Claude's reply, and enters `/status` again.